Memory store contents remain stored by Anthropic in Claude Managed Agents even when an agent's tools run on the customer's own infrastructure. For a session with an attached memory store, the contents are copied into the customer's sandbox for that session. What does stay on customer-controlled infrastructure is the execution of tools and the sandbox's filesystem. This arrangement is known as a self-hosted sandbox.